An internal admin console at a property-management company needs the usual buttons (add, view, edit, browse, remove, retire) for the resources behind its tenant-enquiry agent. The developer would rather write one generic wrapper than four separate screens.

Four Claude Managed Agents (beta) resources share the same six methods. In Python, environments, sessions, vaults and memory stores sit at `client.beta.environments`, `client.beta.sessions`, `client.beta.vaults` and `client.beta.memory_stores`, and each exposes `create`, `retrieve`, `update`, `list`, `delete` and `archive`. TypeScript shares these method names. In Go, the resources are `Environments`, `Sessions`, `Vaults` and `MemoryStores` under `client.Beta`, with `New`, `Get`, `Update`, `List`, `Delete` and `Archive`.

One set of buttons therefore maps onto all four, for example `client.beta.sessions.delete` or `client.beta.vaults.archive`. Agents need a different screen, because they have `archive` but no `delete`.